**Q: If I send a system message partway through a Claude Managed Agents session, it overwrites the original system prompt, right?**

No, the top-level system prompt stays in place. A system message event, sent through the Claude API's beta Send Events endpoint (`POST /v1/sessions/{session_id}/events`), is appended to the session's system context as a `role: "system"` turn. It supplies privileged context for the turn it accompanies and for all subsequent turns, so it is not a one-turn note.

Check your model first: the event is supported only on models that accept mid-conversation system messages. A request can also hold just one system message, placed last and directly after the `user.message`, `user.tool_result` or `user.custom_tool_result` it accompanies.